**Money Forward's plans for Claude Code**

Money Forward said it planned to extend Claude Code across the full software development lifecycle. In Anthropic's case study, the planned range ran from product discovery and test generation to SRE (site reliability engineering) operations and multilingual code explanations. Those explanations were intended for the company's distributed teams in Japan, India and Vietnam. The case study presents these uses as plans, not as completed work.